Server-managed settings are where the policy for Claude Code cloud sessions is set. Managed settings that an administrator deploys to developers' computers don't reach cloud sessions. If developers in a Claude Enterprise organization preparing for the HIPAA configuration will run cloud sessions, an Owner should set their policy in server-managed settings and include the keys from the managed settings file. Cloud sessions are part of the unified HIPAA configuration and aren't available under the earlier one for Claude Code (local mode) and Cowork (local mode).